Access Transparency is a record of access to your data by Anthropic personnel, for everything the feature covers, and you reach it through the Compliance API. Two delays apply. Recording begins within 2 hours after Access Transparency turns on. Each event then reaches your Activity Feed within 2 business days of the access that it describes. On Claude Platform, the record has no entries for data held in customer-owned storage, meaning a bucket in your own cloud account.